**My coordinator runs on Claude Opus 5.6 and its workers on Claude Sonnet 5.6. Is the session budget divided between them, and which model's prices apply?**

The budget is not divided. In a Claude Managed Agents multiagent session (beta, `managed-agents-2026-04-01`), each agent runs in its own thread, meaning a separate event stream with its own history and model. The session budget is a single cap that all of those threads draw from, and per-thread caps do not exist.

Pricing follows each thread's own served model. What the coordinator's thread consumes is charged at Claude Opus 5.6 prices, what a worker's thread consumes is charged at Claude Sonnet 5.6 prices, and both amounts count against the same shared cap.